Turn-by-turn effort selection on the Claude API uses per-message effort, where accepted, to give hard user turns more thinking depth than routine ones. It depends on a decision step that labels each turn. The application can use the task type if it already has that information. Otherwise a classifier makes the call, and both the classifier's cost and its errors reduce the net saving. As with any lever trading capability for cost, the arrangement should be validated on the project's eval.